**Meeting a kernel-separation requirement with Claude Code**

If your security policy says that the agent and the host must be separated at the kernel level, the isolation options that run on the host operating system, such as Claude Code's sandboxed Bash tool and the sandbox runtime, are not the ones to pick. The same holds when your compliance requirements go beyond what any host-level approach delivers. In either case, run Claude Code in a dedicated virtual machine, for example a cloud instance, a local hypervisor guest, or a Firecracker microVM.